**Taking tools away while a skill runs**

A skill author in Claude Code may want certain tools to be unavailable to Claude for as long as an Agent Skill is active. Listing the permitted ones in `allowed-tools` will not achieve this, because that field grants advance approval and leaves every other tool accessible. Removal needs a different SKILL.md frontmatter field, one provided by Claude Code: `disallowed-tools`. Tools named there drop out of the set available to Claude.